**Expected call count drives an advisor cost setting**

A conversation likely to need just one or two consults falls short of the three-call threshold, so leave the advisor's `caching` off there and turn it on when three calls or more are expected. The call count itself can shift, because an executor model running at lower effort may seek advice less frequently. Test several effort levels on the models and tasks you actually use, with the advisor present and absent. Both points concern the advisor tool, `advisor_20260301`, a beta Claude API feature that gives an executor guidance from a higher-intelligence model.